# Review comments: switching a Docker Compose server to the `bedrock-mantle` endpoint

A pull request changes `compose.config.yaml` for a self-hosted Claude Managed Agents server that uses Amazon Bedrock and PostgreSQL:

```yaml
store:
  backend: postgres
  allow_unencrypted_credentials: true
inference:
  provider: bedrock
  api: messages
  model_id_prefix: "us.anthropic."
  list_models: false
```

**On `api: messages`.** This moves calls from the default `invoke_model` API to the Claude in Amazon Bedrock (`bedrock-mantle`) endpoint. Update the server's AWS role with it: `bedrock-mantle:CreateInference` takes the place of `bedrock:InvokeModel` and `bedrock:InvokeModelWithResponseStream`.

**On `model_id_prefix`.** The server puts this text before each model ID. `us.anthropic.` is the default for `invoke_model`, whereas `messages` defaults to `anthropic.`. The line looks like a leftover, so delete it unless it is deliberate.

**On `list_models: false`.** The default is `true`, which has the server read Amazon Bedrock's lists of Claude models. Those lists are what let agents use a model released after our server version. Please explain why it is off. Like `api` and `model_id_prefix`, this setting is for `bedrock` only.

**On the missing `region`.** Leaving out `inference.region` is valid for `bedrock`, which then takes the Region found by the AWS SDK's default chain. Adding it makes the AWS Region explicit. The only other provider that uses it is `vertex`, where it is mandatory.

**On `allow_unencrypted_credentials`.** The description says that we can now discard `CMA_STORE__CREDENTIALS_ENCRYPTION_KEY`. We can't. Docker Compose always needs the key, as does a database that has ever had one, a server with `git.allowed_hostnames` set, and one that stores OAuth credentials without a secret manager. Losing or overwriting our only copy would lose every credential that it encrypted.